**`claude -n`, `/rename`, and `Ctrl+R` in Claude Code**

Each of these sets the name of a Claude Code session, which is a saved conversation, at a different moment. The `-n` flag names it at startup:

```bash
claude -n auth-refactor
```

The `/rename` command names it while the session is running, and the name also appears on the prompt bar:

```text
/rename auth-refactor
```

`Ctrl+R` works in the session picker, the interactive list of saved sessions, where it renames whichever session is highlighted.